Two Python services can call the Claude API and still send different API versions, one `2023-06-01` and the other `2026-10-21`. A difference in the major version of the `anthropic` SDK explains it. The service sending the earlier date is consistent with a 1.x release of the package, and the one sending the later date is consistent with 2.x. Comparing the installed `anthropic` versions is the quickest way to account for the mismatch.